**Client SDKs and the webhook `delivery.secret`**

`delivery.secret` is the HMAC signing secret that a client passes in `events/subscribe` when it registers a webhook under SEP-3415, the Model Context Protocol Events extension (created 2026-10-05, Final). Two recommendations apply to client SDKs. They SHOULD generate this secret for the application, and they SHOULD NOT expose an interface that encourages hand-picked values.